The path `/mnt/session/outputs/` matters in Claude Managed Agents (beta) because files the agent writes there during a session can be retrieved afterwards. Retrieval uses the Files API in two steps: list the files scoped to the session, then download them by ID. The listing includes mounted input files as well, so the TypeScript loop skips anything not downloadable.

```typescript
const files = await client.beta.files.list({
  scope_id: session.id,
  betas: ["managed-agents-2026-04-01"],
});
for (const f of files.data) {
  if (!f.downloadable) continue;
  const resp = await client.beta.files.download(f.id);
  const buffer = Buffer.from(await resp.arrayBuffer());
}
```